**Can a self-hosted Claude Managed Agents server verify SSO tokens without ever calling the identity provider?**

Yes. Add `jwks_file` to the provider's entry in `auth.issuers`, the YAML list of OpenID Connect issuers whose tokens the server accepts. Its value is the path of a JSON Web Key Set file. The server then takes the signing keys from that file and never contacts the issuer.

The field has no default. Without it, the server fetches keys over the network from the `issuer_url` host and from the `jwks_uri` host in the issuer's discovery document. This example uses placeholder values:

```yaml
auth:
  issuers:
    - name: corporate-sso
      issuer_url: https://login.example.com
      audiences:
        - cma-server
      jwks_file: /etc/cma/jwks.json
      roles:
        - group: engineers
          role: developer
```